**`agent.custom_tool_use` in Claude Managed Agents**

`agent.custom_tool_use` is the event that a Claude Managed Agents session puts on its event stream for each call to a custom tool, meaning a tool that your application services itself. The event carries the tool's `name`, its `input` and an `id`. A `session.status_idle` event follows with `stop_reason.type` equal to `"requires_action"`, and the session stays paused until the application answers. With the Python SDK, an application can store each call as it iterates over the session's `stream`:

```python
pending = {}
for ev in stream:
    if ev.type == "agent.custom_tool_use":
        pending[ev.id] = ev
```